# Briefing for administrators: configuration controls in Claude Code 2.0.65 to 2.0.71

This briefing covers controls that Anthropic added to Claude Code, its agentic coding tool, which matter to people who set it up for a team.

**Enterprise managed settings (2.0.68).** This release added support for enterprise managed settings. A customer that wants the feature contacts its Anthropic account team to have it enabled.

**Permissions for a whole MCP server (2.0.70).** An MCP server makes tools available to Claude Code, and permission rules allow or deny those tools. Version 2.0.70 introduced a wildcard so that one rule covers every tool from a server:

```
mcp__server__*
```

The pattern works in both directions, to allow all of the server's tools or to deny all of them.

**Bedrock base URL (2.0.71).** For Bedrock, the environment variable `ANTHROPIC_BEDROCK_BASE_URL` began to be respected for two further operations, token counting and inference profile listing.

**Configuration command (2.0.71).** The `/config` command gained the alias `/settings`. It also gained a toggle that enables or disables prompt suggestions.

**Shell detection and file search (2.0.65).** Claude Code detects the shell automatically, and the `CLAUDE_CODE_SHELL` environment variable overrides that detection. The override is useful when a user's login shell differs from the shell they actually work in. The same release added the `fileSuggestion` setting, which supplies a custom command for `@` file search.